**Q: From what I understand, the commitments feature in Meeting Memory by Grain tracks what other people promised me and not just my own to-dos. Do I have that right?**

You do. The component is called what-do-i-owe, and although the name points at the user's own obligations, its scope is wider. The Claude marketplace listing for Meeting Memory by Grain says it recovers open commitments from Grain meetings and presents them as a ledger with three parts: what the user owes, what others owe the user, and unowned loose ends. Among the uses that the listing gives for what-do-i-owe are questions from the user about their action items or promises.